When storing Security posture results fetched from Claude Platform's Compliance API, a developer needs to know which organization they describe and when. The organization's UUID is in `organization_id`, and the single RFC 3339 UTC time at which all controls were evaluated is in `evaluated_at`. The controls themselves arrive as objects in a never-empty array named `controls`. Whether attestation comments were read is recorded in `comments_status`, and the constant string `security_posture` appears in `type`.